A hospital system's counsel learns that a senior vice president may have an undisclosed relationship with a vendor. She mostly handles harassment complaints and is unsure which records and interviews this kind of matter needs.

The employment-legal plugin in Anthropic's claude-for-legal repository asks her to classify the matter at intake. Its internal-investigation skill uses the investigation type to suggest the right sources checklist, the list of sources to gather. Five types are offered:

- HR: harassment, discrimination, retaliation
- Financial misconduct: expense fraud, procurement irregularities, embezzlement
- Executive misconduct: COI (conflict of interest), undisclosed relationships, governance failures
- Whistleblower: retaliation for protected activity
- Other: described briefly by the user

Her matter fits executive misconduct. Claude then generates the checklist for that type and asks whether it fits, so she can have items marked N/A or add sources specific to the situation.